**Help desk reply: "Can I start using Claude Sonnet 5 on Bedrock today?"**

Thanks for the ticket. The answer depends on three things: the model, the account and the credentials.

*The model.* Amazon Bedrock has no single rule for all Claude models. Each one gets its own access criteria. Claude Sonnet 5 is among those open to every Amazon Bedrock customer, together with Claude Haiku 4.5, Claude Opus 4.7, Claude Opus 4.8, Claude Fable 5 and Claude Fable 5.1. Should you want a model outside that group, look up its criteria on the Amazon Bedrock model access page of the AWS console.

*The account.* You need an AWS account in which Amazon Bedrock model access is enabled for each Claude model that you plan to call, so confirm it for Claude Sonnet 5. You also asked whether the AWS CLI is mandatory. It is optional, though having it installed and configured is handy for managing credentials.

*The credentials.* You mentioned Messages API requests. Those go to Claude in Amazon Bedrock, which serves `/anthropic/v1/messages` on the `bedrock-mantle` endpoint. The other endpoint, `bedrock-runtime`, is where `Converse` and `InvokeModel` calls go (Claude on Amazon Bedrock). For Claude in Amazon Bedrock, pick one of three authentication paths according to your security requirements:

1. A Bedrock service role, which is the recommended path.
2. An IAM assumed role, for access federated through an identity provider.
3. A bearer token, which AWS calls an Amazon Bedrock API key and which is the least preferred of the three.

Tell us which path fits, and we will route the request to an AWS administrator if a role is needed.